**One of the MCP servers in my Claude Code plugin never shows up, and there's no error. How do I catch this before I ship?**

Run the plugin validator:

```bash
claude plugin validate
```

Claude Code 2.1.281 (September 23, 2026) added MCP server checks to this command. It reports three kinds of problem: `.mcp.json` entries that would be silently dropped at load, `${user_config.*}` references that are undeclared, and insecure URLs. The first kind fits your symptom, because a silently dropped entry gives no error when the plugin loads. The checks came with 2.1.281, so if the validator says nothing about your MCP servers, confirm your installed version with `claude --version`.